**Programmatic TypeScript migration in the email-agent demo**

The programmatic option for migrations in the email-agent demo of the anthropics/claude-agent-sdk-demos repository is a short piece of TypeScript. It imports `Database` from `"bun:sqlite"` and `readFileSync` from `"fs"`, opens the email database, reads the SQL migration file into a string and executes that string against the database with `db.exec`.

```typescript
import { Database } from "bun:sqlite";
import { readFileSync } from "fs";

const db = new Database("database/emails.db");
const migration = readFileSync("database/migrations/add-imap-uid.sql", "utf-8");
db.exec(migration);
console.log("Migration complete!");
```